Claude Desktop on third-party (3P), the deployment mode that routes inference through a provider you configure, needs network access arranged as part of setup. You must allow its required hosts through your firewall. If you plan to deliver the configuration with the Enterprise Admin Console, one of the available delivery models, you must also allow that console's sign-in and configuration hosts.